**Q: My terminal reads Claude Code's OSC 7501 status. It used to say "done" while a background command was still running, so I stopped trusting it. Was that ever fixed?**

It was improved in Claude Code 2.1.326, released November 16, 2026. OSC 7501 is the Program Status Protocol, through which Claude Code reports a session's status. After that release, the reports listed background commands, monitors and MCP tasks. A session that is waiting on any of those shows as working, where it had previously shown as done. If you wrote off the indicator because it announced completion while background work was pending, try it again on 2.1.326 or later. Running `claude --version` tells you which release is installed.